If a tool prompts you to enter a key before it will call Claude, give it a Developer API key. The same credential is the choice for a server whose host offers no identity provider to issue signed workload tokens. CLI sign-in, Workload Identity Federation and App Attest are each tied to a single workspace, while this Claude API credential can cover either one workspace or several.